Machine-learning engineer Adaeze wants to work with Claude on code that lives on a remote build server instead of on her laptop. Her administrator, who manages Claude Desktop on third-party (3P), is preparing the firewall change request and needs to know what to put in it.

The feature is SSH remote sessions, which are enabled when `sshHostAllowlist` is set. With that key set, the perimeter firewall, the corporate network control over reachable hosts, must allow `downloads.claude.ai`. The administrator requests a hostname (SNI) rule for HTTPS on port 443, with no path-level rules.

The host may already be on the allowlist for Adaeze's laptop. Devices that use the standard installer always need `downloads.claude.ai`, whatever the settings are, because it serves the VM workspace bundle and the Claude CLI binary.